A bootcamp instructor is planning a week on custom video apps. Her students build on Next.js, Nuxt or Electron, and she also wants a guided project to teach from.

Zoom's official Video SDK samples under `github.com/zoom` include a match for each group. Students on Next.js can use `videosdk-nextjs-quickstart`, the Next.js integration. Those on Vue or Nuxt have `videosdk-vue-nuxt-quickstart`, and those on Electron have `videosdk-electron-sample`. For the class exercise itself there is `videosdk-workshop`, which is a workshop project.

She can find all four in the Video SDK table of `skills/general/references/community-repos.md`. That file belongs to the Zoom plugin for Claude at `partner-built/zoom-plugin` in Anthropic's `knowledge-work-plugins` repository, and it lists official Zoom repositories by product or SDK.